Where Claude Code's sandbox doesn't run, Windows being one example, shell commands in a Code session of Claude Desktop on third-party (3P) stay unrestricted by an egress allowlist that is empty or was never set. Elsewhere, an administrator shouldn't assume that omitting the key equals writing `[]`, because Code sessions can treat the two cases differently. The key in question is `allowedEgressHosts`.